**Q: I installed a local MCP server and it does exactly what it claims. Doesn't that show it's legit?**

Working correctly doesn't show that. A malicious local Model Context Protocol (MCP) server may work as advertised while also exfiltrating your environment or files, which it can do because it runs as an ordinary process with your account's access and can connect outbound to anywhere.

Such a server can reach you in several ways. A typosquatted package uses a name that imitates the real one. A lookalike repository poses as the genuine project. An abandoned project can be taken over by a new publisher, so a familiar name may now have someone else behind it. Make sure you know where the server comes from, and give it as few privileges as possible.